An e-book conversion pipeline lets Claude request shell commands, but when the converter fails, Claude receives a blank result and has no error message to work from. The developer captured only normal output and threw the error stream away. With the Claude API's bash tool (`bash_20250124`), the application is expected to return both: stdout (regular output) and stderr (error output) go together into one `tool_result` block, the block that carries a tool's output back to Claude.

Each call is a single round trip. Claude requests a command, the pipeline runs it in its bash session, and the combined output goes back. Claude then does one of two things: it requests another command in the same session, or it responds with text. The pipeline's loop should handle both, running further commands as they arrive and stopping when a text answer comes instead.